A validation error greets Kenji the first time his cost-tracking service parses live data: it expected a number for the spend figure and received text in quotation marks.

The service reads Get Cost By Dimension (`GET /v1/organizations/analytics/cost`), the Claude API's beta endpoint for cost across a date range. Each row in its `data` array has a `cost` object, which in the example response is:

```json
{
  "amount": "41280.000000",
  "currency": "USD",
  "list_amount": "51600.000000",
  "requests": 128
}
```

The fields do not share one type. `amount` and `list_amount` are decimal strings, `currency` is the string `"USD"`, and `requests` is a JSON number. Kenji corrects his schema to accept strings for `amount` and `list_amount`, converts them to decimals before adding rows together, and leaves `requests` numeric. His key for these calls is an API key with the `read:analytics` scope; an Admin API key also works.